**Picking up a Claude Code turn that broke off midstream**

To finish a turn whose response was cut short, send Claude Code the message `continue`. How you send it depends on the session. At an interactive prompt, it is simply your next reply. For a run started with `-p`, the non-interactive mode, you first resume that session after the connection has become stable, then send `continue` there. This is the fix for the family of API errors that end with the sentence "The response above may be incomplete."